`mcp__claude_ai_Apollo_MCP__apollo_mixed_companies_search` is the tool that the `/apollo:prospect` skill, in the Apollo plugin for Claude Code and Cowork, uses for its second step, searching for companies. The skill passes `q_organization_keyword_tags` for industry or vertical, `organization_num_employees_ranges` for size and `organization_locations` for geography, and it sets `per_page` to 25. The filter values come from the user's description of the ideal customer.